**Q: I'm new to the Anthropic Terraform provider and keep seeing `anthropic_federation_rule`. What does this resource actually do?**

It is an authorization rule that binds an external OIDC (OpenID Connect) identity to Anthropic. At token exchange, the rule evaluates its match conditions, which are the requirements the verified JWT has to satisfy, and mints an OAuth access token for the resolved target, meaning the identity the token acts as.

Each minted token is scoped to a single workspace where the rule is enabled. A rule can be enabled for more than one workspace, and in that case the caller chooses the workspace at exchange time. The Anthropic Terraform provider is in public beta, so breaking changes may require updates to your configuration.